**Tidying the Zeeg CRM with Claude**

*Question: Our Zeeg contact list has the same people entered twice and half the fields blank. I gather the Claude plugin has something for exactly that?*

It does. The `crm-hygiene` skill in the Zeeg plugin for Claude exists to keep the Zeeg CRM clean, and it works through the Zeeg MCP tools. It finds people and companies whose records are duplicated or incomplete, which addresses both of the problems you describe. For the blanks, the skill fills missing fields using booking and form context as its material. A further job is linking people to their companies, so that a contact in the Zeeg CRM is tied to the company record it belongs with.